**Q: Did Rocket Money actually compare models before picking Claude for Rowan? I assume they tested a few.**

They did. Aaron Dignan and Chase Adams, the two leaders building Rocket Money's financial agent Rowan, ran their own internal tests across models, and Claude's approach to agentic engineering kept producing the highest quality output and reliability in those tests. The pair came to the comparison with relevant experience: before Rocket Money they had spent years building an AI automation platform together, which meant writing integrations for every major model. Adams said the moment it clicked for him was Opus 4.5, which could complete complex tasks in a single pass.